A federation issuer in Anthropic's Workload Identity Federation should correspond to exactly one SPIRE trust domain, the `<trust-domain>` part of a SPIFFE ID like `spiffe://<trust-domain>/<path>`. Every trust domain has its own signing keys and its own OIDC Discovery Provider, so each is registered separately. A federation rule is then bound to the issuer that owns the SPIFFE IDs it matches.